**Detailed input gives the best generated prompts**

Detailed information about a task and the desired output formatting is what produces the best results when Claude is asked to generate a prompt template, according to Anthropic. That guidance applies to a tool meant both for newcomers to prompt engineering, whom it helps, and for experienced prompt engineers, whose time it saves. The tool is the prompt generator in the Anthropic Console, announced on May 20, 2024.